**I'm new to this: does each agent script get its own shell? And can I leave a dev server running in the background?**

For `bash` in a cloud environment, in a Claude Managed Agents session with async tools, all of a thread's scripts share that thread's shell. A call can therefore wait for the running one to finish. The working directory and environment variables can carry over between calls, even from one script to another, but the shell can restart at any time, so don't depend on that state.

A background process like your dev server has three quirks. It doesn't keep the session `running`, it can outlive an interrupt, and it can stop once the sandbox has received no calls for a few minutes.